As a client-side tool, the text editor tool runs in the developer's own environment, where it lets Claude view, create and edit files. Its zero data retention status is Eligible, with the caveat that restrictions apply to Covered Models. The endpoint to which this data handling status applies is `/v1/messages` with the `text_editor` tool.